The stdio transport in the Model Context Protocol (MCP) gives each direction of traffic its own stream. To reach the server, the client writes to the server's `stdin` (standard input). To reach the client, the server writes to `stdout` (standard output). Neither party has to wait its turn, because client and server may each send a message at any time. Both must run on the same machine.